A museum audio-guide backend calls Claude through Amazon Bedrock's `bedrock-runtime`. Visitors chat for hours, and the developer wants a summary generated whenever someone enters a new gallery, but isn't sure where to switch the beta on.

The feature is on-demand compaction: a request with `"compaction": {"type": "summarize"}` returns a summary block that replaces earlier messages. On `bedrock-runtime` it is in beta through the InvokeModel API, and the beta, `compact-2026-09-04`, is sent in the request body.

Supported models there are Claude Fable 5.2, Mythos 5.2, Fable 5.1, Mythos 5.1, Fable 5, Opus 5.6, Opus 5.5, Opus 5, Opus 4.8, Opus 4.7, Opus 4.6, Sonnet 5.6, Sonnet 5.5, Sonnet 5, Sonnet 4.6, and Haiku 5.5. Claude Mythos 5 and Mythos Preview aren't listed. Later requests carrying the summary block need the beta too.